**Just installed the Cloudinary plugin in Claude. One OAuth login and everything works, right?**

Mostly, with one exception. After installing the Cloudinary plugin for Claude, you authorize via OAuth to connect your Cloudinary account. The Mediaflows server, which handles automated media workflows and is one of the plugin's five MCP servers, is different: it requires manual API key setup. If you plan to ask Claude for something like setting up a Mediaflow to auto-optimize images on upload, set up that API key in addition to the OAuth authorization.